**Q: Quarkus Agent plugin: it does more than generate new projects, right?**

Yes, project generation is only one of five areas. According to its listing in the Claude plugin marketplace, Quarkus Agent, the plugin made by Quarkus, is an MCP server (a server that provides tools to AI coding agents), and its tools cover the following:

- project scaffolding
- dev mode lifecycle
- extension skills
- Dev MCP proxy
- documentation search

Scaffolding is the item that matches setting up a new project. The remaining four go beyond it, from handling the lifecycle of dev mode to searching documentation. All five serve the plugin's stated purpose, which is to let AI coding agents create, manage, and interact with Quarkus applications.